A university research group shares one workspace on the Claude platform, and its coordinator, Chinedu Alexander, has lost track of who belongs to it after a term of students coming and going. He would like to see everyone in that workspace without checking people one at a time.

The endpoint for this is List Workspace Members, one of the Claude API's beta organization endpoints. It uses the GET method on the workspace's members path:

```
GET /v1/organizations/workspaces/{workspace_id}/members
```

Chinedu replaces `{workspace_id}` with the ID of the group's workspace. The path carries no `{user_id}`, because the request concerns the workspace's members as a whole and does not single out one person. A GET on the longer path ending in `/members/{user_id}` is a different endpoint, Get Workspace Member.